Agentic work does not follow human-team productivity, according to the code-modernization plugin, so its plans give no delivery estimate, dates, weeks or person-months. Phases are instead ranked with a `Scale:` line of S, M, L or XL, tied to each phase's share of the assessment's complexity index. That line sits under a `#### Phase N — <name>` heading along with `Command:` (exactly one of `/code-modernization:modernize-transform`, `-uplift` or `-reimagine`), `Modules:` (ids exactly as in `topology.json`), `Risk:` (a level plus the top 2 risks and mitigations), and checkbox `Entry criteria:` and `Exit criteria:`. Build commands and the progress pane read this fixed format, which `modernize-brief` prescribes.